**Q: Which official Zoom Apps samples are behind on the SDK, and are they still any use?**

The migration guide in the Zoom plugin's zoom-apps-sdk skill flags four official repositories as using older versions of `@zoom/appssdk`, the Zoom Apps SDK. Three are marked outdated. The repository zoomapps-advancedsample-react is on 0.16.0; it works, but an update is recommended. In zoomapps-customlayout-js, on ^0.16.8, the Layers API may differ. The sample zoomapps-texteditor-vuejs is on ^0.16.7, and its Y.js pattern is still valid. The fourth, zoomapps-serverless-vuejs on ^0.16.21, is only slightly outdated, and its Firebase pattern is still valid. For comparison, the guide recommends v0.16.26 or later and names zoomapps-sample-js (^0.16.26) as the current sample.